A DAO contributor needs to show what the treasury held on the last day of March, while the usual export only shows today's holdings.

In TRES Finance, the `organizationBalance` query accepts two optional arguments for past dates, as documented by the tres-report-create skill of the TRES Finance plugin for Claude Code. `balanceDate: DateTime` reconstructs balances at that date; this is the Time Capsule path, and passing `RAW_BALANCES` with `balanceDate` is promoted to `HISTORICAL_BALANCE`. `commitId: UUID` pulls from one specific commit snapshot instead. Omitting both gives current balances.

For the March figures, the variables would look like this:

```json
{
  "balanceDate": "2025-03-31T23:59:59Z",
  "exportFormat": "RAW_BALANCES",
  "exportName": "Asset Balances 2025-03-31",
  "currency": "usd",
  "outputFormat": "CSV"
}
```